For email and social channels, the `performance-report` skill in Anthropic's Marketing plugin specifies which metrics a channel report should show. The email list is emails sent, delivered and bounced, open rate, click-through rate, unsubscribe rate and conversion rate. The social list is impressions and reach, engagement rate (likes, comments and shares), follower growth, click-through rate and top-performing posts.